An analyst at a hospital supplier finds that her monthly write-ups of budget differences come out in a new shape each time she asks Claude. A Variance review project fixes the inputs. A project in Claude stores files and instructions that each chat inside it uses, and this one holds four kinds of file: a commentary template, an account mapping, last month's approved commentary as an example of the format, and the month's budget-vs-actuals export. For March the set might be commentary-template.docx, account-mapping.xlsx, february-commentary-approved.docx, and march-budget-vs-actuals.xlsx. She uses her own versions or the closest files she has. After each close she adds that month's export, including its transaction detail, and she starts every new chat about variance commentary inside the project.